Before scheduling any work, the developer of a houseplant-care assistant lists what she must request from her admin in order to read the log of Anthropic staff views. So far the list has only question marks.

On Claude Platform, that log consists of `anthropic_access` events, which Access Transparency delivers to the Compliance API Activity Feed. Reading them takes two things:

1. The Compliance API must be on.
2. She needs a key that can read the Activity Feed. A Compliance Access Key qualifies, and so does an Admin API key that can read the feed.

With both in place, she reads `anthropic_access` events from the feed.

Claude Platform on AWS is the exception to the second item. The Compliance API must still be on there, but requests are signed with AWS credentials instead of using such a key.